The cim-builder skill in Anthropic's Investment Banking plugin (repository anthropics/financial-services) is intended for three situations: preparing sell-side materials, drafting a Confidential Information Memorandum (CIM), and organizing company data for a sale process. Its description lists the phrases that trigger it: "CIM", "confidential information memorandum", "offering memorandum", "info memo", "draft CIM" and "sell-side materials".